A karaoke bar's song-request bot should use every tool on its remote playlist server except the one that wipes the queue. Its aging code can only name the allowed tools, so the developer updates that list whenever the server adds one.

The bot still sends `mcp-client-2025-04-04`, the deprecated beta header of the MCP connector, which links the Messages API to remote Model Context Protocol (MCP) servers. Migration takes two edits. Change the header to `mcp-client-2025-11-20`. Then remove `tool_configuration` from the server definition and put tool configuration in the `tools` array as an MCPToolset object. That pattern supports allowlisting, denylisting and per-tool configuration, so one tool can be disabled by name:

```json
{
  "mcp_servers": [
    {
      "type": "url",
      "url": "https://mcp.example.com/sse",
      "name": "example-mcp",
      "authorization_token": "YOUR_TOKEN"
    }
  ],
  "tools": [
    {
      "type": "mcp_toolset",
      "mcp_server_name": "example-mcp",
      "configs": {
        "clear_queue": {
          "enabled": false
        }
      }
    }
  ]
}
```